**Cloud-native network controls for agent deployments**

Cloud-native network controls can be combined with any of the isolation technologies used for Claude Code or Agent SDK agents: the sandbox runtime, containers, gVisor or VMs. Two of these controls shape where the agent can connect. First, the agent containers run in a private subnet with no internet gateway. Second, cloud firewall rules, such as AWS Security Groups or GCP VPC firewall, block all egress (outbound traffic) except to your proxy.